**Q: I've been keeping my agent's network wide open because I'm afraid a tight allowlist will break its memory store. Is that a real risk?**

No. In a Claude Managed Agents (beta) cloud environment, the resources you attach stay available to the agent regardless of `allowed_hosts`, the list of hosts that `limited` networking opens to the sandbox. That holds for three kinds of attachment: files, memory stores, and GitHub repositories.

So you can switch to `limited` networking and list only the hosts the agent needs, and it keeps its memory store along with any attached files or repositories. You don't have to add a host to preserve access to them. After you tighten the environment, start new sessions and stop the running ones, which can keep the old limits until they end.